To return all traces settings of a Claude API telemetry destination (an OTLP/HTTP endpoint that receives OpenTelemetry spans) to the defaults used on create, one `null` is enough. To adjust only some of them, send an object containing just those settings, and the rest stay as stored. Either form goes in the `traces` parameter, typed `BetaTelemetryDestinationTracesParams` or null, of the beta request `POST /v1/organizations/telemetry_destinations/{destination_id}`.